**Q: The happy path works on my computer-use-demo branch. I've tested plenty of UIs, but I don't know this one's weak spots. Which edge cases are worth trying?**

The `verify` skill in the computer-use-demo directory of Anthropic's claude-quickstarts repository lists three useful probes. The first pairs an older model with a newer tool version, and the expected result is a clean 400 shown in the app's error box, not a crash. The second toggles Thinking to Off before the first message is sent, which the skill's Playwright script `drive.py` does when `THINKING=Off` is set. The third switches models in the middle of a session.